# HTTP 403 when detaching a Claude Tag Bundle

A 403 status on `DELETE /v1/organizations/claude_tag/bundles/{bundle_id}/targets/{target_id}` does not by itself say which error occurred, because four endpoint-specific codes share that status. They are `organization_level_scoped_api_key_required`, `compliance_configuration_restricted`, `claude_tag_writes_not_enabled` and `api_key_scope_missing`. These make up the listed error codes of the Claude API's beta Claude Tag endpoint Detach Bundle, in addition to the general HTTP errors.